**Q: Claude desktop app, Personal Finance. Where's the toggle to hide balances?**

Open Personal Finance, click the 3 dots menu, and choose Turn on privacy mode. The full path is Personal Finance > 3 dots menu > Turn on privacy mode, and it is the same on the web as on desktop. Privacy mode is the setting, announced in the Claude changelog on December 18, 2026, that hides your balances in Personal Finance (a beta feature) while leaving chats visible. On iPhone and Android the switch sits elsewhere, under Personal Finance > Settings > Privacy mode.